An interface built on Claude Managed Agents may need to show the agent's words as they are being written, without waiting for the finished response. The session event stream can carry live previews of the response text during generation, which serves that need. Managed Agents refers to these previews as event deltas.